**`decision: "block"` in a Claude Code PostToolUse hook**

When a Claude Code `PostToolUse` hook, which runs after a tool has executed, returns `decision` with the value `"block"`, Claude Code places the hook's `reason` next to the tool result. The `reason` field is the explanation shown to Claude. Despite its name, `"block"` doesn't hide anything: the original output still reaches Claude. Replacing that output takes a different field, `updatedToolOutput`.